Model deprecations, found at https://platform.claude.com/docs/en/about-claude/model-deprecations, lists two things for every Claude model: its lifecycle status and its retirement commitment. A commitment of this kind reads like the one for Claude Fable 5.2, whose retirement is not sooner than November 9, 2027. The page is also the reference for retired models, which may still be available on other cloud platforms.